`mcp__memory` is the entry that an admin adds to `disabledBuiltinTools` to turn off Claude's memory outside Code in Claude Desktop on third-party (3P). The 3P name refers to Claude Desktop when an organization sends its inference through a provider the organization configures. According to Anthropic's Dec 10, 2026 changelog, the `mcp__memory` entry works in version 19.9903.0 and later of Claude Desktop on third-party (3P).